**The Files API upload call when you run the server yourself**

The Files API lets a client upload an image or document once and show it to an agent by its ID. On a self-hosted Claude Managed Agents server, where the API is in preview and stays off until a file store is provided, the upload call matches the hosted service's upload. The single difference is that the client adds the `self-hosted-files-2026-12-09` beta, without which the server responds with `400`.